`blocked_domains` belongs to the `web_search` tool configuration in the Anthropic Terraform provider's `anthropic_beta_agent` resource, which defines a Managed Agents agent. It is an optional List of String. The web search tool never returns a result whose host is one of the listed domains or a subdomain of one. The attribute cannot be combined with `allowed_domains`, which restricts results to listed domains.

```terraform
# inside tools.agent_toolset_20260401.configs.web_search
blocked_domains = ["ads.example.com"]
```